Naomi handles internal communications and remembers a past software change that employees discovered by surprise. Her company's Claude Enterprise admins are about to pilot unified Claude, which merges chat and Cowork into one experience, and she wants a checklist.

The Claude Enterprise end-user rollout kit has one, used before the pilot and again before the org-wide rollout:

- Send the announcement with the start date and where to ask questions.
- Link the employee pieces: What's changing for you, the Quick-start and the FAQ.
- Give the helpdesk the IT helpdesk cheat sheet.
- Name one person on each team who collects feedback.

The Quick-start includes starter prompts by team. Naomi asks the admins to swap in prompts that use the company's own connectors and files, because people adopt faster when the examples look like their work.